**GPL program turns out to be defective. Who pays?**

You do, under section 15 (Disclaimer of Warranty) of the GNU General Public License v3.0. To the extent permitted by applicable law, there is no warranty for the program. Except when otherwise stated in writing, the copyright holders and/or other parties provide it "as is", without any express or implied warranty, including the implied warranties of merchantability and fitness for a particular purpose. The entire risk as to the program's quality and performance is with you, and if it proves defective you assume the cost of all necessary servicing, repair or correction. Anthropic's anthropics/skills repository reproduces this disclaimer in THIRD_PARTY_NOTICES.md as part of the license covering FFmpeg 7.0.2.